Incidents on Omar's team tend to end with someone typing "should be fine now" and everyone leaving. Nobody checks the dashboard, and the post-mortem he assigns as incident commander often gets dropped when the next fire starts.

Claude Tag, which is in public beta and currently available in Slack, makes Claude a member of the incident channel and covers both closing steps. Through its access to MCP, Claude verifies that the affected metric is back at baseline, meaning its normal level, and confirms this in the thread where the team can see it.

Claude then writes the post-mortem to a version-controlled lessons file that future investigations can read. Omar's part is to give Claude MCP access that reaches the metric and to keep the lessons file under version control. The AI-native SDLC playbook describes this pattern in Stage 6 (Maintain).